**Q: Should I bother mentioning the repo when I ask Claude Tag to fix a bug in Slack? The thread already describes the problem.**

Yes, include it. When your prompt names the repository, it gets cloned before Claude Tag starts working on the bug. A short phrase at the start of the message is enough, such as "in acme/data-pipeline":

```text
@Claude in acme/data-pipeline, reproduce the bug in this thread, fix it, and open a draft PR. Done means CI is green and the PR links back here.
```

The thread supplies the bug report, and the repository name tells Claude which code to work in. The channel also needs a code connection such as GitHub, which Claude uses to read the repo.